**`settings.json` in Claude Code plugins**

`settings.json` became a file that Claude Code plugins could ship as of version 2.1.49, released February 19, 2026. Its purpose inside a plugin is default configuration. A plugin author can include the file so that the plugin carries its configuration defaults along with it.